`crossbeam-api-guide` is a skill in the Crossbeam Skills plugin on the Claude marketplace. It handles any question of the form "how do I get Crossbeam data into X" by routing it to the right access method. Four methods are covered: the REST API, Webhooks/Signals, the MCP server and the in-app AI Chat. After routing, the skill points the user to the exact docs and scopes that apply.